Fetching an archive, unpacking it and reshaping the configuration inside takes only pre-installed commands in a `cloud` environment of Claude Managed Agents (beta). The agent downloads over HTTP with `wget` or `curl`, handles archives with `unzip`, `zip` or `tar`, and locates files quickly with ripgrep (`rg`). YAML goes through `yq` and JSON through `jq`. Text can be filtered with `grep`, `awk` and `sed`, edited in `nano` or `vim`, and compared with `diff` and `patch`. The terminal multiplexer is `tmux`, and version control is `git`.